An HTTP request to `localhost` from a sandboxed command on Windows is judged by the domain allowlist when loopback is closed. It gets there because the client hands it to the sandbox's proxy in the same way as a request to any other host. The cause is that Anthropic Sandbox Runtime (srt), in its alpha Windows support, leaves `no_proxy` unset in the closed loopback mode.